Download mode is the state that a native-USB board such as the Cardputer must be in before flashing can proceed, and the m5-onboard skill (cwc-makers plugin) says there is no software path into it. On the back of the Cardputer, the user presses and holds G0, briefly presses and releases RST while still holding G0, keeps holding G0 for about one more second, and then releases it. A fully dark screen means download mode is active. If the device reboots into the UIFlow firmware instead, G0 was released too early.